**Settings for an on-demand compaction request**

An on-demand compaction request (Claude API beta `compact-2026-09-04`) asks for a summary of a conversation, and it should mirror that conversation's setup. Keep the model, system prompt, thinking, effort, and `cache_control` the same as on the regular turns. With those matched, the summary request reads the prefix that prompt caching has already stored for the conversation. One Python approach reuses a single dictionary, `conversation_request`, that holds all five settings along with the messages.

```python
summary = client.beta.messages.create(
    **conversation_request,
    betas=["compact-2026-09-04"],
    compaction={"type": "summarize"},
)
```